**`security-patterns.yaml` has no effect**

*Question:* I wrote custom rules for Claude Code's security-guidance plugin in `.claude/security-patterns.yaml`. The path is right and I've checked the YAML three times. I assumed the plugin always reads YAML, so why are my rules doing nothing?

*Answer:* YAML support has a condition: the PyYAML Python package must be importable. When a `security-patterns.yaml` file exists but PyYAML cannot be imported, the security-guidance plugin ignores that file, however correct its contents and location are.

The fix is to switch formats and keep your rules in `security-patterns.json` instead of the YAML file. If you want to look into what the plugin did in your session, its runtime diagnostics are in `~/.claude/security/log.txt`.